**With three tools defined, how does the right one get called when Claude asks for it? Do I need a switch statement on the tool name?**

Not if you use `client.beta.messages.toolRunner()`, a method in the beta namespace of the Anthropic TypeScript SDK. It passes the inputs generated by the model into the matching tool, then hands that tool's result back to the model. Tool inputs can be described with Zod schemas or JSON Schemas.

```typescript
const client = new Anthropic();

// searchTool, priceTool and stockTool are your own tool objects
const finalMessage = await client.beta.messages.toolRunner({
  model: "claude-opus-5-6",
  max_tokens: 1000,
  messages: [{ role: "user", content: "Is the blue kettle in stock?" }],
  tools: [searchTool, priceTool, stockTool]
});

console.log(finalMessage.content);
```

Awaiting the runner produces the final message, and its `content` holds the response.